**Q: I log in through our identity provider, and my Bedrock create-session request fails whenever I specify the role. How am I supposed to choose one?**

You don't choose it in the request; the agent supplies it. In Claude Managed Agents on Amazon Bedrock (beta API), a caller signed in through an identity provider (`person_actor`) cannot name a role, and a request holding `execution_identity` or `role_arn` fails. Leave out both, and send in `agent` only the ID of an agent that has an `execution_identity`:

```json
{"agent": "<agent ID>", "environment_id": "<sandbox ARN>"}
```

Posted to `/anthropic/v1/sessions`, this creates a session that runs as the agent's role. If the agent has no role, the request fails with a 400 error. Only a caller that signs in as an IAM role can create that agent and give you its ID.